**Q: The ending on my `Refusing to use <path> as an isolation worktree` error in Claude Code doesn't match any of the well-known ones. How do I work out what to do?**

Follow the message itself. For endings without a special recovery, it names both the problem and the fix, such as removing a `core.worktree` redirect or recreating the worktree.

One case needs care. If the message says the directory's git identity could not be verified, deal with the named cause before deleting anything, because the directory may be healthy. The cause might be a symbolic link in the worktree's path or git itself failing to run. When you do recreate the worktree, salvage needed changes from the old directory first; it stays on disk.